**Decision guide: is `shopping_agent_sdk` the right runtime for your host?**

Anthropic's `anthropics/commerce-agents` repository offers its shopping agent on several runtimes. `shopping_agent_sdk` is the one built on the Claude Agent SDK, and its README recommends it when your host consumes a finished turn and the SDK's loop is what you build on. These questions test that fit.

*Can your interface wait until the turn ends?* This runtime has no partial-card stream. Presentation payloads accumulate on the toolset, the object that `make_options` returns with the options, and your host receives them in `result.ui` after the turn. That is a difference from the Messages API runtime.

*Do you expect a Session context block?* None is sent here. The shopper's profile, saved memory and cart arrive in the result of `get_preferences`, and two tool descriptions have been adapted to state this.

*Does memory need to be durable?* The toolset from `make_options` keeps the session's provenance state and an in-memory `MemoryStore`. If your host has durable memory, construct `ShoppingToolset(memory_store=...)` yourself and build the options the way the package's `agent.py` does.

*Do you rely on memory extraction, `thinking_mode` or `enable_web_search`?* This runtime applies none of the three. Call `toolset.memory` for memory extraction, pass the effort as `options.effort`, and add the Claude Code CLI's web tool for search.

*Which settings can you pass directly?* In addition to `backend`, `make_options` accepts `config`, `session_id`, `user_id`, `max_turns` and `skills_dir`. The last of these substitutes a project's own skills directory for `../skills`.